Three kinds of match decide when certain Claude Code plugin components come into use. A match between the context of the task and a description causes a skill to be loaded. An event causes the hooks that match it to be called. A tool call that fits the capability of an MCP server gets forwarded to that server. The plugin-structure skill's `component-patterns.md` reference lists these triggers under its activation phase.